**`response.parse_output()?` after a structured outputs request in Rust**

`response.parse_output()?` parses the schema-constrained JSON in a Claude Rust SDK Messages response. Structured outputs make Claude's reply follow the JSON schema in the request, and this call turns that reply into a value, for example a `serde_json::Value`. Code that uses it has no need to search the content for a text block or decode the text itself.

```rust
use serde_json::Value;

let response = client.messages().create(params).await?;
let contact: Value = response.parse_output()?;
println!("{contact:#}");
```

In this snippet `params` includes an `OutputConfig` whose format is a `JsonOutputFormat`.